# Troubleshooting: the Claude API will not add a service account to a workspace

This entry covers failed calls to `POST /v1/organizations/workspaces/{workspace_id}/service_accounts`, the Claude API's Create Service Account Workspace Member endpoint, which adds a service account to a workspace with a chosen role.

**The request was sent with an Admin API key.** Admin API keys are not accepted here. The endpoint needs an OAuth access token with the `org:admin` scope. Obtain one with the command below, or from a workload identity federation rule, and send it as the bearer token.

```bash
ant auth login --scope org:admin
```

**The response is HTTP 400.** Check the workspace whose ID is in the path. Archived workspaces return 400 when a service account is added to them.

**The workspace is not archived, but the request is still rejected.** Look at the service account named in `service_account_id`. An archived service account cannot be added to a workspace, and the endpoint rejects the attempt.

**The response is HTTP 403.** Read `error.details.error_code` in the response body. The code specific to this endpoint is `sandbox_egress_restricted`, which comes with status 403.

**The role value may be wrong.** `workspace_role` accepts `"workspace_admin"`, `"workspace_developer"`, `"workspace_restricted_developer"` or `"workspace_user"`. These four make up the `NoBillingWorkspaceRole` type, so compare the request's spelling against them.

**None of these cases match.** Like any method in the Claude API, this one can also return the general HTTP errors, so a failure may have a cause that is not particular to service account membership.